A nightly cleanup script removes leftover artifacts created by a language-tutoring app. The app's lesson-planning agent now gets mid-task guidance from a stronger model, and the developer wonders whether that guidance piles up on Anthropic's side and needs its own delete step.

With the advisor tool (beta, Messages API), no such step is needed. The tool lets a fast executor model consult a higher-intelligence advisor model, and the advisor's output comes back inside the API response. Once that response has been returned, nothing is stored server-side. If she wants a history of the advice, her app has to save it from the response.

The tool's zero data retention status reads "Eligible (restrictions apply to Covered Models)". The restriction matters: Covered Models such as Claude Opus 5.6 require 30-day data retention, including when acting as the advisor, unless the organization qualifies to use them with zero data retention.